How an end customer uses Claude affects their setup when a platform offers Enterprise Frontier Safeguards (EFS) through Amazon Bedrock. One who serves Claude onward to their own customers gets EFS just for internal use, so the platform gives them two user profiles, the records that identify an end customer to Anthropic. One who purchases API access from the platform needs the access type on their profile changed, and the value to set is `passthrough`.